**Representing a tool call in a Claude Messages API request**

A tool call in conversation content needs an identifier built only from letters, digits, underscores and hyphens (`id`), a tool name between 1 and 200 characters long (`name`), and a map of input values (`input`). For a toolset member, the family can be recorded in `toolset_name`, which uses the same character set as `id` and allows 1 to 64 characters. You may also attach `caller` or `cache_control`. Together these fields make up the `tool_use` block.

```json
{"type": "tool_use", "id": "example_id_2", "name": "lookup_order", "input": {"order": "A17"}, "caller": {"type": "direct"}}
```